A volunteer secretary for a rowing club digs out the club's bylaws, last saved many years ago as `bylaws.doc`. He wants Claude to check the numbering for gaps. The sidebar worked on a letter this morning, but he gets nowhere with this file.

The file format is the obstacle. Claude for Word, the Word add-in for Pro, Max, Team, and Enterprise plans, does not support legacy `.doc` files, even when the Word version itself is supported. The document must be saved as `.docx` first.

He should save the bylaws as `bylaws.docx`, work in that file, and then open the Claude add-in. From there he can ask, "Check the numbering scheme for gaps," or "Flag inconsistent defined terms and broken cross-references." Any other old `.doc` file in the club's archive needs the same conversion before Claude can help with it.